`read:compliance_activities` lets an Enterprise Admin API key read the Activity Feed. It is one member of a set of four Compliance API scopes in Claude Enterprise; the other three are `read:compliance_user_data`, `delete:compliance_user_data`, and `read:compliance_org_data`. All four share a condition: they function only while the Compliance API is on.